**What a Managed Agents session does for you automatically**

A session in Claude Managed Agents is a stateful interaction: an agent (a stored configuration of model, system prompt and tools) running inside an environment. Three behaviors are built into sessions.

The first is context compaction. A conversation with many messages and tool calls can come close to the maximum context. When that happens, the API condenses the session's history on its own, and the interaction continues.

The second is prompt caching. Tokens from the session's history that repeat are cached, which lowers both processing time and cost.

The third is extended thinking, which is on by default. The session's event stream includes `agent.thinking` events, and these indicate only that thinking is progressing. They contain none of the thinking itself, so an application can use them to drive a progress indicator but cannot display reasoning text from them.

To see what a session has consumed, read the `usage` object on the session. Its figures are cumulative over the session, and it holds four kinds of data:

- token counts;
- `server_tool_use`, the number of web search and web fetch requests;
- `list_cost`, the consumption priced at public list rates;
- `active_seconds`, the time during which at least one thread was running.

`list_cost` has the shape `{amount, currency}`. The amount is an integer string in minor units, meaning cents, so `"250"` stands for $2.50 and not $250.